Last week Daniel, a data engineer, opened a pull request that PR Steward began watching on GitHub. Today he switched his personal setting off, expecting to hand that pull request over to a Claude Code cloud session. His request to auto-fix it still fails, and claude.ai/code shows `PR Steward is already watching this PR.`

Daniel has done one of two required steps. PR Steward is the Claude feature that works on GitHub pull requests, and setting your own PR Steward option to **Off** takes care of later pull requests, in every repository. A pull request that PR Steward is already watching needs a second action: you also stop PR Steward on that pull request.

To use auto-fix on last week's pull request, Daniel keeps his option at **Off** and stops PR Steward on that specific pull request.